While looking for a way to manage Claude agents from Terraform, a contractor for a concert-ticketing site finds a tutorial whose `source` line carries Anthropic's name under an unfamiliar namespace. It looks close enough to paste.

It should be rejected. The Anthropic Terraform provider (in beta) has exactly one official source address, `anthropics/anthropic`. A provider is the plugin that Terraform runs to reach a service, and it runs with the user's credentials, so accepting a look-alike would put the ticketing site's credentials in the hands of unofficial code. The contractor checks the `source` value character by character against this entry:

```hcl
required_providers {
  anthropic = {
    source  = "anthropics/anthropic"
    version = "~> 0.3.0" # replace with the newest minor version on the Registry
  }
}
```